**Signing in as an organization admin for Terraform, then switching back**

*I'm an org admin and want to create a workspace and a service account on the Claude API from my terminal. How do I log in for that, and how do I undo it afterward?*

Sign in with the organization admin scope:

```bash
ant auth login --profile admin --scope org:admin
```

That command makes `admin` the active profile. A default Anthropic Terraform provider block uses the active profile, so Terraform can now create organization resources such as workspaces, service accounts, federation issuers and federation rules. Unset `ANTHROPIC_API_KEY` first if it's exported, since it wins over a login.

To return to your `default` profile, run:

```bash
ant profile activate default
```